**Single question in, single answer out, nothing gets saved or sent. Tools or no tools?**

No tools. One-shot Q&A with no side effects is a poor fit for tool use in the Claude API. A tool exists to run an operation on Claude's behalf, such as writing a file, updating a record or querying a system. When your interaction has nothing to run, a tool has nothing to do, and a plain request that returns Claude's text handles it.

Check one thing before you settle on this: whether the answer depends on information Claude lacks. Data outside its training or specific to your system, such as current prices or database contents, still has to be fetched by a tool.